**Q: I've only ever handled `end_turn` and `max_tokens` as stop reasons in the Claude Messages API. What else is on the list?**

Six more values exist. The `StopReason` type has eight in total:

- `"end_turn"`
- `"max_tokens"`
- `"stop_sequence"`
- `"tool_use"`
- `"pause_turn"`
- `"refusal"`
- `"model_context_window_exceeded"`
- `"schema_enforcement_failed"`

Code that handles only `"end_turn"` and `"max_tokens"` has no branch for `"stop_sequence"`, `"tool_use"`, `"pause_turn"`, `"refusal"`, `"model_context_window_exceeded"` or `"schema_enforcement_failed"`. Each value is a lowercase string with underscores where it has several words, so match them exactly as written.